**Fit, signals and engineers: what to request from Common Room**

Finding engineers at a company means querying Contacts where `companyWebsite` is `eq` the domain and filtering on `title`, or turning to `ProspectorContact` with `companyDomain` and `title` when the people are outside the workspace. Assessing fit draws on `about`, `employees`, `subIndustry`, `technologies` and `leadScores`. Describing an account's signals takes `leadScores` again, together with `researchResults`, `surgingTopics`, `recentNews` and `recentJobOpenings`. A table in Step 3 of `account-research`, a skill in the Common Room plugin, assigns these requests to their questions.